A formulation scientist is handed ten designed binder sequences and asked which residues might degrade chemically or get clipped by enzymes. Two items in the developability profile of Anthropic's binder-gauntlet skill cover this.

Item B1 lists chemical liabilities, each with its solvent exposure and interface membership: deamidation (NG ≫ NS > NT/NN), Asp isomerisation (DG, DS), Asp-Pro, exposed Met/Trp (oxidation), N-X-S/T sequons, free Cys and N-terminal Gln. Item B5, protease exposure, lists canonical trypsin, chymotrypsin and Asp-N sites that sit in loops with high SASA (solvent-accessible surface area).

The bundled script `scripts/sequence_profile.py` produces the sequence-level table from a FASTA file or `--seq`, including liability motifs with positions and candidate protease sites. On first use in a new environment, this command should end "self-test passed":

```
python3 "${CLAUDE_SKILL_DIR}/scripts/sequence_profile.py" --self-test
```